**Organization settings for the Claude Science desktop app**

Organization settings let an organization control these parts of the Claude Science desktop app: connectors, skills, the sandbox network allowlist, SSH hosts, Modal, model endpoints, memory, and access to previously saved Claude Science work. Three things have no organization setting: web search, dictation, and telemetry. The standalone app closed on December 16, 2026 (January 8, 2027 for Enterprise), and Claude Science is now in Claude.